A platform engineer at a robotics firm is planning a weekend upgrade of the company's Claude apps gateway, the server configured by `gateway.yaml` that handles sign-in and inference for Claude Code and Claude Desktop. One of the managed policies has a `desktop` block, where Claude Desktop settings are set directly, and it still holds keys for a self-hosted session host.

Those keys will stop the upgraded server from starting. From Claude Code v2.1.300 on the gateway server, any key in a `desktop` block whose name starts with `selfHosted` makes the gateway fail at boot. The rule goes by prefix, so it is not limited to the session host keys. The order of work matters: the engineer searches every policy's `desktop` block for names beginning with `selfHosted`, removes them, and only then moves the gateway to v2.1.300 or later.